**When to use a routing workflow**

A routing workflow, in which input is categorized and then sent to a specialized pipeline, suits some Claude applications better than others. It works best under these conditions:

- The application handles distinctly different types of requests.
- Those request types need different processing approaches.
- The goal is to optimize for quality over simplicity.
- The developer can clearly define 3-10 meaningful categories.

A video script generator with six genres, each needing its own tone, falls within that range of categories.